**Scope of Anthropic's tool loop walkthrough**

Anthropic's walkthrough "Reading the requests of a Messages API tool loop" examines a single tool call. Behind that one call are two requests to the Messages API and their two responses, and the walkthrough follows them field by field. A tool loop is the back-and-forth between an application and Claude when Claude uses a tool. The walkthrough is listed with the thinking examples on Claude Platform.